Who executes a tool determines its label in Inference hooks, the Claude Enterprise feature that sends Claude's tool calls to an AI security server for a verdict. Execution by the Claude API during the request gives `"platform"`. When Anthropic runs the tool within the requesting application, the label is `"application"`. A connector, MCP server, or other server known to Anthropic gives `"third_party"`, which implies no vetting. Everything else, typically run by the calling application, is `"client"`. The label is found in `tool_info.type` on each `tool_use` block.